An individual developer who already works with the `gh` CLI can let Claude Code cloud sessions use that same token. Once it is sent to the developer's Claude account, sessions reach every repository the token can access, with no need for the Claude GitHub App on those repositories. The terminal command that does this is `/web-setup`. It is unavailable where Zero Data Retention is enabled or the HIPAA configuration is applied, and Team and Enterprise members need an Owner to turn on **Quick setup** before it appears.